**Q: I assumed a Managed Agents session keeps revising until the outcome passes. Is there actually a cap?**

There is. On a `user.define_outcome` event in a Managed Agents session (beta), the `max_iterations` field is the number of evaluate-then-revise cycles allowed before giving up. The default is 3 and the maximum is 20, so revision is never open-ended. When the cycles run out with the criteria still unmet, the `span.outcome_evaluation_end` event reports a `result` of `max_iterations_reached`. One final acknowledgment turn follows before the session goes idle, but no further evaluation runs. You can read the field on the echoed `user.define_outcome` event returned by List Events, `GET /v1/sessions/{session_id}/events`, where it is typed as a number or null.